**Q: I don't know which Claude model should take over after a refusal. Can the API pick for me?**

It can. With server-side fallback (beta) on the Messages API, pass the string `"default"` as `fallbacks`. The API then retries on whichever model Anthropic recommends for that refusal's category. In the Python SDK:

```python
client = anthropic.Anthropic()

response = client.beta.messages.create(
    model="claude-opus-5-6",
    max_tokens=1024,
    fallbacks="default",
    messages=[{"role": "user", "content": "How do I prevent buffer overflows in C?"}],
    betas=["server-side-fallback-2026-07-01"],
)
print(response.model)
```

The recommendation depends on the category, and some categories may have none. When no model is recommended, the request stays refused, so keep handling refusals in your code.